**Can we treat the Purview labels in Claude's activity feed as the definitive classification, and assume that no event means an unlabeled file?**

Neither assumption is safe. The Microsoft Purview sensitivity label values on a `claude_file_text_extracted` activity in the Compliance API (`GET /v1/compliance/activities`) come from unsigned text inside the file. That makes the contents of `purview_sensitivity_labels` a signal to alert on, not proof of how the file is classified.

Silence proves nothing either. The labels of some files are not read, so a file can carry a label and still produce no such record. Build alerts on the labels that do show up, and avoid reporting a file as unlabeled just because the feed has no text-extraction activity for it.